Sejal Parikh, Staff Product Manager at HubSpot, said her biggest shift with Claude Cowork was "thinking about skills as team assets, not personal ones." A skill here is a workflow built for a repeatable task. Her reasoning was that if she has built a workflow that saves her 30 minutes a day, her whole team probably needs it too. Her team accordingly shares its skills for repeatable tasks so that anyone on it can use them.